**`content.type` is `not_sent` on our Inference hooks file frames. Where are the bytes?**

Check `content.reason`. `not_enabled` means your organization hasn't turned content on (the **Send file content** setting, which an Owner turns on). `not_supported` means that upload route doesn't send content. `null` means neither explanation fits.

When content is sent, `file.content` has `type` `base64` and a `data` field holding the whole file as the upload route received it. The encoding is padded base64 per RFC 4648 section 4. A Python handler can branch on the type:

```python
import base64

content = frame["file"]["content"]
if content["type"] == "base64":
    file_bytes = base64.b64decode(content["data"])
else:
    reason = content["reason"]
```

Here `frame` is the parsed JSON request body. File frames come from file checks, which are in beta within Inference hooks for Claude Enterprise organizations.